**Q: New to this plugin. Does Claude for Financial Advisors come with any ready-made disclaimer wording I can start from?**

A: It does. The SEC compliance checklist in the compliance skill of Anthropic's Claude for Financial Advisors plugin, a July 2026 snapshot of the rules, has a library of template disclosures in five categories: general advisory, performance, forward-looking, testimonial and third-party rating. The templates are meant to be adapted to the firm's approved language. The general advisory one reads: "Advisory services offered through [Firm], an SEC-registered investment adviser. Registration does not imply a certain level of skill or training." The bracketed `[Firm]` is a placeholder for the firm's name.